Amara, a site reliability engineer, wants her monitoring board to show failure counts and fetch times for each token issuer in her Anthropic organization. So far she has had nothing to plot.

List Federation Issuers (`GET /v1/organizations/federation_issuers`), a beta organization endpoint of the Claude API, shows two nested objects on the federation issuer in its example response:

```json
{
  "jwks": {
    "type": "discovery",
    "ca_cert_pem": "ca_cert_pem",
    "discovery_base": "discovery_base"
  },
  "poll_status": {
    "consecutive_failures": 0,
    "last_fetched_at": "2019-12-27T18:11:19.117Z",
    "next_poll_at": "2019-12-27T18:11:19.117Z"
  }
}
```

The `jwks` object there has `type` `"discovery"` along with `ca_cert_pem` and `discovery_base`. The `poll_status` object holds what Amara can chart: `consecutive_failures`, `last_fetched_at` and `next_poll_at`. Her collector must use an OAuth access token with the `org:admin` scope, because Admin API keys are not accepted.